Greta keeps an inventory of every tool her engineering department uses, and one column records the terms under which each tool is released. A developer has asked to add a collection of pull request review helpers, so she needs to fill in that column.

The tool is the PR Review Toolkit (`pr-review-toolkit`), a plugin in Anthropic's `claude-plugins-official` repository, and its README gives the license as MIT. Greta can therefore enter "MIT" in the row for this plugin. For the description column, the plugin bundles six review agents: comment-analyzer, pr-test-analyzer, silent-failure-hunter, type-design-analyzer, code-reviewer and code-simplifier. The MIT statement comes from the PR Review Toolkit's own README and describes that plugin.